Ingrid volunteers as the lone maintainer of a food bank's donation page. She has the live page and its source code, and she wants the accessibility problems both corrected and then verified, not merely listed.

That whole cycle is the job of accessfy-auditor, a component of the Accessfy Accessibility Checker – WCAG 2.2 plugin in the Claude marketplace. It runs a full accessibility check-and-fix loop with Accessfy, working on a page and its source code together. The loop has four steps in order. First it checks the page, and next it reads the evidence. It then fixes the code, and finally it checks again. For Ingrid, the last step supplies the verification that she wanted, since the donation page is examined a second time after the code has been changed.